# Two routes to Active, compared

An OAuth app for Sign in with Claude (beta) can reach the **Active** status in the Claude Console in two ways, and the label means something different in each.

| | Publish for review | Limit to your organization |
| --- | --- | --- |
| Action | Submit the app to Anthropic | On **Settings**, pick your organization under **Who can link** and save |
| Review | Yes | None needed |
| Who signs in when **Active** | Any Claude user | Members of that Claude Console organization only |

On the first route, Anthropic may approve immediately. Otherwise the app sits **In review**, with test users still able to sign in. The outcome usually arrives by email to the person who published. A result of **Not approved** leaves sign-in to test users, and a further review is requested from Anthropic support.

The second route needs no review, but it has a deferred cost. Opening the app to outsiders later can stop members from signing in until Anthropic approves it. For an app that Anthropic hasn't approved, the way out is **Test users only** under **Who can link**. Up to 10 members go on the **Test users** list before you save, and then you publish the app.

Organization-only apps are one of four cases in which publishing departs from the standard flow. The other three are apps with Linked billing, organizations with invoiced billing, and organizations whose default workspace is in the EU. Find out whether any of them applies before choosing a route.